**Who made the zip file decides which import button to click**

During a zip file import in Claude Desktop for Claude for Government, the app wants to know whether the export is yours. If another person created the file, the matching option is **Import sessions only**. If you exported the file on your old computer and are moving your data to a new one, click **Import as my own**.